**Q: Our security team dislikes rules like `*.claude.ai`. Can we allowlist Claude Desktop with exact hostnames only, no wildcards at all?**

You can cut the wildcards down, but you can't remove them entirely. Certain subdomains are generated dynamically and must remain wildcards. This narrower set of Anthropic hosts replaces the broad list for Claude Desktop:

```text
anthropic.com
api.anthropic.com
s-cdn.anthropic.com
assets-proxy.anthropic.com
claude.ai
a.claude.ai
assets.claude.ai
downloads.claude.ai
*.livepreview.claude.ai
claude.com
platform.claude.com
sso.claude.com
*.livepreview.claude.app
*.claudeusercontent.com
*.claudemcpcontent.com
```

Eleven entries are exact hostnames, and four stay as wildcards: the two `livepreview` patterns, `*.claudeusercontent.com`, and `*.claudemcpcontent.com`. The third-party hosts for browser checks are still required with this list: `hcaptcha.com`, `*.hcaptcha.com`, and `challenges.cloudflare.com`.